**Can I add the new settings to my running deployment early?**

*Question:* To save time in the window, I'd like to put the 0.20.0 settings into the live config of our self-hosted Claude Managed Agents install today. We're on 0.17.0, so I only need the "From 0.17.0" list, correct?

*Answer:* Wrong on both counts, though working early is right. The "From" lists of release-specific changes are cumulative: begin with the first, newest one (From 0.18.0) and stop only after the one for the release you run. Unless an item says otherwise, make the changes before the maintenance window and edit only the new release's files. Leave the live configuration alone, because the old release doesn't start with a setting that it doesn't support.